Putting a hand up a second time, after an answer didn't make sense, can feel incredibly daunting to a student, said Adam Webster of Caterham School. His point was that a student can keep asking an AI assistant without judgment until the idea clicks. Fear of asking questions is one of three barriers, alongside waiting for a teacher and needing personalized support, that Anthropic's case study says are removed by RileyBot, the K-12 assistant Webster designed on Claude.